An in-house legal team that wants a contract checked against its own negotiation playbook can get four outputs from one skill: clause analysis, flagged deviations, suggested redlines and a business impact analysis. None of this counts as legal advice, by the skill's own statement: "All analysis should be reviewed by qualified legal professionals before being relied upon." The skill is review-contract, which ships in the Legal Productivity Plugin inside Anthropic's anthropics/knowledge-work-plugins repository on GitHub.